# Choosing a `desktopHome` value in a third-party Claude Desktop deployment

Claude Desktop v2.31226.0 (2026-10-08) gave administrators of third-party (3P) deployments a key called `desktopHome`. It controlled Unified Claude (beta), which combines Chat and Cowork into one experience with Cowork's agentic capabilities.

| Goal | What to configure | Result in v2.31226.0 |
|---|---|---|
| Adopt Unified Claude | `standard` | Unified Claude was turned on. |
| Remove Chat and Cowork | `off` | Both were turned off entirely, and Code was not affected. |
| Keep the split for now | Leave the key out | Chat and Cowork stayed separate until November 10, when Unified Claude was to go on for all orgs. |

The exact value mattered: one that the app did not recognize, such as `Standard`, read as `off`.

**What setting the key overrode.** With either value in place, `chatTabEnabled`, `chatAdvancedFileAnalysisEnabled` and `coworkTabEnabled` had no effect. The Setup window's Allowed surfaces section gained the switches "Opt into the new Chat and Cowork unified view" and "Chat and Cowork unified view". While the key was set, Allow Chat, Allow Cowork and Advanced file analysis were hidden but kept their values, and a single "Chat and Cowork unified retention period" set both retention periods.

**Other visible changes in that release for third-party deployments.** A model that offered 1M context and had the preference from `inferenceModels[].prefer1m` or `modelPrefer1mContext` appeared as one model picker entry, with no standard entry beside it. New sessions on it used the 1M context window, also for people who had picked the standard entry, while sessions already started kept theirs. Previously the preference only moved the starting selection, and only for the first model. In the Code tab, suggested-task cards lost "Send to cloud", an option that third-party deployments cannot use.